In the `/pre-meeting` skill of Anthropic's Claude for Financial Advisors plugin, the held-away alts line summarizes what a connected alternative investment platform reports for a household, including upcoming capital calls. If the platform's read marks capital calls as not available, the line says that the platform doesn't give them, using the platform's own words where the read quoted any. Two shortcuts are forbidden: working out a schedule from an unfunded commitment, and writing "none" when the platform didn't say so.